One mismatched byte in a checkpoint's opening line is enough to throw the checkpoint out. When verifying your Access Transparency transparency log (in beta, read through the Compliance API), you build `axt.anthropic.com/<organization UUID>` yourself and require the first line of each signed checkpoint to equal it exactly. The comparison happens before signatures or proofs are examined. That first line is known as the origin line, and each organization's log has its own fixed origin.